Two old branches of a fitness app's code-fixing bot need reconciling. One declares `text_editor_20241022`, the other `text_editor_20250124`, and the developer doing the merge expects to find a feature difference that explains why both exist.

Both strings are versions of the text editor tool, the Anthropic-defined tool on Claude Platform that lets Claude view, create and edit files. On March 13, 2025, standalone documentation for the tool was introduced with `text_editor_20250124`. That version was optimized for Claude Sonnet 3.7, but its capabilities were identical to those of the previous version, so both branches cover `view`, `create`, `str_replace`, `insert` and `undo_edit`.

The date inside the version string differs from the March 13, 2025 date of that entry. The command set changed afterward: `text_editor_20250429`, released on April 29, 2025 for Claude 4, removed `undo_edit`. When choosing the merged bot's version, the developer matches it to the model in use.